The reference custom tool loop for Claude Managed Agents, written for the TypeScript SDK's beta sessions API, can restart and pick a session back up from its events. One consequence affects custom tools, the tools that your own code runs: a tool that was running when the process died runs again. Write the tools behind your `callTool` function so that repeating a call is safe.